Staying within AWS narrows the Mythos options for an agent that browses or controls a desktop with the beta browser and computer use SDK toolsets in Python or TypeScript. Version 5.2 is out in either case, because neither AWS offering lists Claude Mythos 5.2. One offering, Claude Platform on AWS, has no Mythos entry at all. That leaves Claude Mythos 5 and Claude Mythos 5.1, which are listed through the Messages API on Amazon Bedrock.